`settings.*` events get two treatments from sec-default, Claude Code's built-in security mod for organizations. First, the mod continues them past the user tier, which holds the plugins a person installs, so no user hook rewrites what any caller reads as settings. That protection includes sec-default's own policy reads. Second, any settings event other than a read that a plugin raises passes only when a person caused it.